`claude-fable-5`, `claude-mythos-5`, `claude-opus-5-5` and `claude-opus-5` follow the same pairing rule as Claude Opus 5.6 when they act as executor (the model carrying out the task) in the Claude API's beta advisor tool. Each accepts nine advisors, the models consulted for strategic guidance: Mythos 5.2, Fable 5.2, Mythos 5.1, Fable 5.1, Mythos 5, Fable 5, Opus 5.6, Opus 5.5 and Opus 5. One consequence is that a Claude Fable 5 or Claude Mythos 5 executor can take advice from Opus 5, Opus 5.5 or Opus 5.6.